YMCA South Australia has a custom Claude skill for Children's Services risk assessments, which must meet specific criteria from legislation while also including details tailored to the physical location. IT Manager Regan Marshall explained that, with a bit of context and a few examples, the skill can read a draft risk assessment, compare it to the legislation, and determine if the controls are specific enough to that site. It returns coaching questions that address the gaps instead of a risk assessment, so the site director still does all the work.